After each round of a hillclimb eval on Claude Platform, the executive summary is written again by a model, and its final form is a 4-part summary. The text is markdown and is stored in `state.json`, the file an adapter hands to the report renderer, under `narrative` in the `summary` object. Which variant came out best is recorded separately, by its id, in `best_variant` within that same object. A state may omit either one.